**Why marking the tool result for caching didn't produce a hit**

You placed a prompt cache breakpoint on a `tool_result`, Claude answered, the user wrote back in plain text, and the Claude API cache missed from a point earlier than your breakpoint. Two thinking blocks vanished with that reply: the one ahead of the final answer and the one ahead of the tool call. The second sat before the breakpoint, and the miss begins at the earliest removed block. The cause is stripping of earlier thinking, which Claude Haiku 4.5 does by default. So do Claude Sonnet 4.5, Opus 4.1, Opus 4 and Sonnet 4 on platforms that still serve them.